`interrupt()` in the TypeScript Agent SDK has a special outcome when it is called before a session's first turn starts. Claude Code aborts that first turn as soon as it starts. The messages in that turn that appear under `still_queued`, the list of pending user message UUIDs in the interrupt receipt returned by Claude Code v2.1.205 or later, get no response.